**Q: We're standing up a replacement for a compromised Claude Enterprise MCP tunnel, and I want to keep my Docker Compose directory. Do I follow the usual directory preparation?**

Not in this case. After the Owner creates the new tunnel and before you install, change `TUNNEL_ID` and `TUNNEL_DOMAIN` in `.env` to the new tunnel's ID and domain. Then, in place of the normal commands that prepare the deployment directory, run this in your directory:

```bash
sudo install -d -m 0700 -o 65532 -g 65532 data
```

Keeping the directory is ruled out if the old tunnel's banner said "This is a beta tunnel." Use a new directory then, because the old `.env` can hold the old token or key.